Workflow run threads in Claude Managed Agents (beta) are separate in context but not in storage. Each thread has its own conversation history, while all threads of a run work in the session's one container and see the same files. A dynamic workflow that wants several agents to judge independently therefore has to write prompts that keep each agent away from the others' files. A reviewer of the workflow should check those prompts for such a restriction.